Years of brewing logs sit in a folder of text files at a craft brewery, and Tobias wants an agent that finds every batch using a certain hop, corrects typos, and checks current hop information online. He has begun sketching his own functions for opening files, matching filenames and searching text.

He can skip that work on Claude Managed Agents, which supplies an agent toolset: built-in tools that the agent uses in its sandbox, the environment where a session's tools and code run. The set has eight members: bash, read, write, edit, glob, grep, web fetch and web search. With the logs in the sandbox, glob and grep cover locating files and text, read, write and edit cover the corrections, bash covers shell commands, and web search and web fetch cover the online lookups.